**If nobody can attach Bundles, is Claude's repository access fixed?**

*That was my conclusion after we enabled Claude Tag read-only mode.*

That conclusion goes too far. Claude Tag Bundles give Claude access to things such as repositories, and read-only mode does make claude.ai and Slack refuse a person attaching or detaching one. The mode still permits some Bundle changes, however, including editing what a Bundle holds, so people can widen Claude's access while it is on. To catch some of those edits, have the scripts or Terraform configuration that call the Claude Tag API compare each Bundle's contents with what they set. That API is in beta and restricted to Claude Enterprise organizations.